Sana keeps several repositories inside one workspace folder. She wants her TypeScript Agent SDK agent to move into a working copy she prepared earlier and later hop to a second one, and she needs to know which folders qualify.

The `EnterWorktree` tool switches into an existing git worktree when given `path`, and the rule depends on where the session is.

On first entry, the target must be a registered worktree of the current repository. In a multi-repo workspace like Sana's, a registered worktree of a repository nested inside it also qualifies. A plain copied folder doesn't meet that condition.

From within a worktree session, the target must be under `.claude/worktrees/` of the session's repository:

```json
{ "path": ".claude/worktrees/second-attempt" }
```

Sana should place her second worktree there. She also can't combine `path` with `name`, since the two inputs are mutually exclusive.